`--matter` is a mode of the chronology skill in the litigation-legal plugin of Anthropic's anthropics/claude-for-legal repository, and it is the default for in-house litigation counsel. It reads the case theory and key facts from `matter.md` and pulls documents from the storage sources declared under `## Landscape` in CLAUDE.md, such as Google Drive, SharePoint, Gmail, iManage or a CLM. The output shows what happened across the dispute, tagged for advocacy use. The file `history.md` is treated as the running internal log of decisions, holds and reserve memos, and is intentionally kept out of the chronology.